# How to test a Claude skill and make one improvement

A skill is a set of written instructions that Claude opens when a job matches it. This procedure comes from Claude Academy's AI Fluency for Scientists (beta) course, where it is a 5-minute exercise.

1. **Open a new chat.** A fresh conversation leaves Claude with only the skill to go on. If memory is on, switch it off for this chat only, and do so before you send the first message. The Help Center explains how.

2. **Run the skill.** Use material of your own, or have Claude invent an input if you have nothing to share:

   ```text
   Make up a realistic input for my [name of your skill] skill and show it to me. Then use the skill on it.
   ```

3. **Fix the output by hand.** Paste it into a document and edit until it reads the way you wanted. When the first result already meets that bar, give the skill a harder input.

4. **Return your version in the same chat** and ask what should change:

   ```text
   This is a better version of it:

   [your improved version]

   What would you change about the instructions in the skill in order to do this more reliably?
   ```

5. **Have Claude apply the changes**, still in that chat:

   ```text
   Make those changes to the skill. Then show me the instructions.
   ```

6. **Reread the instructions.** Point out to Claude anything you would still improve. If Claude can't edit the skill itself, ask for a step-by-step guide to making the changes.